An administrator for an architecture firm's drafting assistant is filling in the form that connects her Azure key to Claude. She sees a **Client ID** box and is about to paste in Anthropic's application ID. That box stays empty.

Adding an Azure Key Vault key as a customer-managed encryption key (CMEK) follows the same pattern on Claude Platform and Claude Enterprise. Under **Encryption keys**, she clicks **Add key**, enters a **Display name**, selects **Azure Key Vault**, and clicks **Continue**. On Claude Enterprise, she first selects a checkbox confirming that she has read the CMEK documentation.

The dialog then shows an **Organization tag**. She checks that her key carries it, because verification fails without it. She enters **Vault URI**, **Key name** and **Tenant ID**, leaves **Client ID** blank, and clicks **Add**. On Claude Enterprise, adding the key can't be undone.